**Q: I'm starting a security review of our AI agents. Is there a standard list of threat categories to work from?**

Anthropic's guide "Zero Trust for AI Agents" has a chapter on current threats to agentic systems, and it draws on the threats identified by OWASP. The chapter names five: prompt injection, tool and resource hijacking, identity and access privilege abuses, memory and context poisoning, and supply chain risks. It describes agentic systems as facing a distinct threat landscape.

The guide also cautions against treating such a list as the whole defense. In its words, "Chasing individual threats keeps you reactive," and it argues that Zero Trust principles provide a more durable foundation than responding to each threat one at a time.